# Code review: a token counting request for a stock lookup

This body was submitted for the Claude API's beta `POST /v1/messages/count_tokens` endpoint:

```json
{
  "model": "claude-opus-5-5",
  "messages": [{"role": "user", "content": "What's the S&P 500 at today?"}],
  "output_format": {"type": "json_schema", "schema": {"type": "object"}},
  "tools": [
    {
      "name": "get_stock_price",
      "input_schema": {
        "type": "object",
        "properties": {"ticker": {"type": "string"}},
        "required": ["ticker"]
      }
    }
  ]
}
```

**Replace `output_format`.** That parameter, a schema for Claude's output format, is deprecated and will be removed in a future release. Move the schema to `output_config.format`.

**Describe the tool.** A client tool, meaning one that your code runs, is defined by `name`, `description` and `input_schema`. Leaving out `description` is permitted, but including it is strongly recommended. The `input_schema` is in order: it is a draft 2020-12 JSON schema for the `input` the model writes in `tool_use` blocks.

The revised body:

```json
{
  "model": "claude-opus-5-5",
  "messages": [{"role": "user", "content": "What's the S&P 500 at today?"}],
  "output_config": {
    "format": {"type": "json_schema", "schema": {"type": "object"}}
  },
  "tools": [
    {
      "name": "get_stock_price",
      "description": "Get the current stock price for a given ticker symbol.",
      "input_schema": {
        "type": "object",
        "properties": {
          "ticker": {
            "type": "string",
            "description": "The stock ticker symbol, e.g. AAPL for Apple Inc."
          }
        },
        "required": ["ticker"]
      }
    }
  ]
}
```

**Expect tool and MCP errors.** As more tools or MCP servers join the request, the caller should recognize `available_tools_limit_exceeded`, `tool_name_conflict`, `tool_reference_unresolved` and `mcp_server_name_invalid`, all with HTTP status 400. The code `organization_mcp_servers_disabled` differs, because it arrives with status 403.